Reviewing the issuers configured for workload identity federation takes an `org:admin` OAuth token, since this part of the Claude Admin API does not accept an API key. With the short-lived token exported as `ANTHROPIC_AUTH_TOKEN`, and no `ANTHROPIC_API_KEY` set to take precedence over it, the listing is one command:

```bash
ant beta:organization:federation:issuers list
```

The `create` and `archive` subcommands work on the same resource, known as `client.beta.organization.federation.issuers` in Python and `/v1/organizations/federation_issuers` in REST.